A knowledge manager at a law firm wants to archive each week's summary of rule changes. She needs to know where the file lands, how it is named, and which part of the agent is allowed to create it.

In Reg Monitor, the Managed Agent template in Anthropic's claude-for-legal repository, that part is `digest-writer`. It is the worker that holds write access, with the `Read`, `Write` and `Edit` tools. It has no connectors and does not touch untrusted documents, which in this design means regulatory feed content.

The digest is a dated Markdown file:

```
./out/reg-digest-<YYYY-MM-DD>.md
```

Besides producing the file, `digest-writer` emits a `handoff_request` for Slack delivery. It does not post the message; the orchestrator routes that request to a Slack send worker. For her archive, the manager can collect the dated files from `./out/`.